**Update Plugin and Plugin ownership**

Update Plugin, `POST /v1/organizations/plugins/{plugin_id}`, changes and pins the version of a Plugin that is served to members, and it acts only on Plugins owned by the organization. A Plugin owned by a member cannot be updated through it; the request returns HTTP 403. The endpoint belongs to the Plugins API, which is limited to Claude Enterprise organizations.